**One user question, two HTTP calls. Is that normal?**

*My network log shows two calls to the Claude Messages API for a single weather question. Is my code sending duplicates?*

Two requests are expected when Claude calls a tool. The Messages API takes a conversation and returns Claude's next message, and sometimes that next message is a tool call. Your code then builds a second request from the first response, adding the tool's result, and the reply to that request carries the answer.

In an example with `claude-opus-5-6`, "What should I pack for Lands End today?" first produced a `get_weather` call with `stop_reason: "tool_use"`. The packing advice arrived in the second response, which had `stop_reason: "end_turn"`.